Fourteen named tools make up the tool set of one Razorpay listing on the Claude marketplace. Read roughly in the order of a purchase, they are `search_products`, `get_product_details`, `add_to_cart`, `update_cart_item`, `remove_from_cart`, `view_cart`, `clear_cart`, `get_offers`, `apply_offer`, `remove_offer`, `get_address`, `create_checkout`, `complete_checkout` and `get_order_status`. All 14 belong to Shop by Razorpay, whose stated purpose is agentic commerce across merchants in India, from product discovery to payments.